**Q: TypeScript, inline JSON schema, Claude structured outputs. Which import, and what type comes back?**

Import `jsonSchemaOutputFormat` from `"@anthropic-ai/sdk/helpers/json-schema"`, wrap the schema with it, and pass the result to `client.messages.parse()` in `output_config.format`. Structured outputs make Claude's response conform to that schema, and Zod isn't needed.

```typescript
import { jsonSchemaOutputFormat } from "@anthropic-ai/sdk/helpers/json-schema";

const client = new Anthropic();

const response = await client.messages.parse({
  model: "claude-opus-5-6",
  max_tokens: 1024,
  messages: [{ role: "user", content: "Ticket: Login fails, needs a fix today." }],
  output_config: {
    format: jsonSchemaOutputFormat({
      type: "object",
      properties: { title: { type: "string" }, urgent: { type: "boolean" } },
      required: ["title", "urgent"],
      additionalProperties: false
    } as const)
  }
});
```

Because of `as const`, `response.parsed_output` is typed `{ title: string; urgent: boolean } | null`. An imported or generated schema gives `unknown` instead. The helper transforms the schema by default (`{ transform: false }` as the second argument sends it unchanged). It doesn't validate the response, so violations of unsupported constraints such as `minimum` go uncaught.